During code review on a wedding venue's proposal builder, a teammate notices that the second Claude call sends only the workspace id and drops the presentation skill. The author reasoned that the skill had been named once already.

In the Anthropic Go SDK, a follow-up request on the same container repeats the Agent Skills. Its `anthropic.ContainerParams` holds the same `Skills` list, and the container id is added next to it:

```go
next := anthropic.MessageNewParams{
    Model:     "claude-opus-5-6",
    MaxTokens: 16000,
    Container: anthropic.MessageCreateParamsContainerUnion{
        OfContainers: &anthropic.ContainerParams{Skills: skills},
    },
    Tools: []anthropic.ToolUnionParam{
        {OfCodeExecutionTool20260521: &anthropic.CodeExecutionTool20260521Param{}},
    },
    Messages: history,
}
if response.Container.ID != "" {
    next.Container.OfContainers.ID = anthropic.String(response.Container.ID)
}
```

`skills` is the `[]anthropic.SkillParams` from the first request, `response` is that request's result, and `history` is the conversation so far. The `if` guard is needed because `response.Container.ID` is empty when the response has no container. A bare id through `OfString` is meant for requests that use no skills.